The small team behind an event-ticketing help bot is eligible for Enterprise Frontier Safeguards (EFS, in beta) but doesn't want to operate a storage bucket yet. It would still like to use its own encryption key and keep Anthropic's staff from reviewing flagged activity.

Enterprise Data Controls matches that situation. It is a set of features for EFS-eligible workspaces that use Anthropic-managed storage, meaning storage that Anthropic runs, instead of EFS. The team can use a customer-managed key (CMEK), which is a key in its own key management service. On Claude Platform it can also turn off Anthropic Human Review, the setting that lets a small Anthropic team review what automated safety monitoring finds.

The team should describe this setup accurately. Anthropic still stores the Sealed Safety Data (encrypted prompts, responses, and model reasoning), so Enterprise Data Controls isn't EFS and isn't Zero Data Retention (ZDR).